A startup's head of sales has a customer agreement reviewed with AI help. The analysis looks thorough, and she is tempted to sign on the strength of it, but it includes a reminder to involve a lawyer. She asks whether that note signals a problem with this particular deal.

It does not single out her contract. The `/review-contract` skill in Anthropic's Legal Productivity Plugin gives Claude a standing instruction: "Always remind the user that this analysis should be reviewed by qualified legal counsel before being relied upon for legal decisions". The reminder applies to every review.

The reason is stated in the skill itself, which says Claude assists with legal workflows but does not provide legal advice. Her course is to pass the analysis to qualified legal counsel before she relies on it for the decision to sign.